# Retrospective: the Security posture alert that an attestation did not clear

**Background.** Our monitoring job reads current Security posture results through the Compliance API. Security posture is the claude.ai page that measures Claude settings against Anthropic's recommended controls. The job raised an alert for an automatic control rated `failed`.

**What happened.** An administrator believed the control was in place and attested it as Completed on the page. The save was allowed, since most controls take an attestation, automatic ones among them, whatever their check says. On the next run the endpoint still returned `failed`.

**Why.** For an automatic control, a check compares the current value (`current_value`) with the recommended value (`desired_state`). That check normally decides the result unless an attestation is in effect. An attestation is a person's statement and not a check outcome, and the two disagreed here. The endpoint's response treats this case specifically: an automatic control attested as Completed while its check fails is `failed`. The same rating goes to a control that misses its recommended value or is attested as Failed (`control_failed`).

**Ideas we dropped.**

* Having the job write a different attestation. The Compliance API reads attestations, recorded changes and current results, and it has no way to make an attestation. Someone permitted to attest does that in claude.ai.
* Expecting the page to fix the setting. Security posture reports on settings without modifying them.

**Action.** The alert text now tells the responder to compare the setting with its recommended value first, and to treat a Completed attestation as insufficient while the check is failing.